On an aging server at a textile mill, the system clock has slipped seven minutes. The Python service there that screens Claude prompts now refuses every call from Anthropic, and the developer is tempted to stretch the allowed time gap to an hour.

The clock is what needs fixing. In Inference hooks, a feature limited to Claude Enterprise organizations, the `webhook-timestamp` header records when the request was signed, as Unix time in seconds written as a decimal string. The receiving server must reject a value more than 5 minutes from its own clock, whether ahead or behind. A gap that large means either that the request was replayed or that the clocks disagree.

```python
TOLERANCE_SECONDS = 300

try:
    signed_at = int(timestamp)
except ValueError:
    return False
if abs(time.time() - signed_at) > TOLERANCE_SECONDS:
    return False
```

`timestamp` is the header's value, and `abs` covers both directions.